**Worked example: the four texts Claude produces for one refund**

In the refund-request example of the ticket-deflector skill (Anthropic's Small Business plugin), a fictional customer, Sarah M., reports a cracked cutting board set. Claude produces four texts, each with its own destination.

**1. The reply, for the customer.** The owner reviews and approves this draft first:

> Hi Sarah,
>
> So sorry to hear your cutting board set arrived cracked — that's definitely not okay. I've pulled up your order and I'm issuing a full refund of USD 64.00. You should see it back on your original payment method within 3–5 business days.
>
> Thanks for letting me know, and I appreciate your patience. Really sorry about this.
>
> [Owner name]

The brief message combines an apology, the exact amount, the expected timing and thanks, over the owner's name.

**2. The refund prompt, for the owner.** Approving the draft is not enough to move money. A second prompt states the amount, the customer's name and email address and the transaction ID, and closes with "Reply Y to proceed." PayPal issues the refund only once the owner replies Y.

**3. The note, for the HubSpot contact.** It is logged after Gmail sends the reply:

> "Ticket Deflector — 2026-04-23: Customer reported damaged product. Full refund of USD 64.00 issued via PayPal (PP-3847-XXXX). Reply sent via email."

**4. The report, for the owner.** One line confirms that the reply was sent, that the refund of USD 64.00 was issued under PP-3847-XXXX, and that the HubSpot note was logged.